**Q: I want to register a Slack channel with Claude Tag and give it instructions from Python. Which IDs go in the call?**

Slack's own IDs go in, for both the workspace and the channel. With the Claude Tag API (beta, Claude Enterprise organizations only), the Python SDK call is:

```python
client = anthropic.Anthropic()

channel = client.beta.organization.claude_tag.slack_channels.create(
    slack={"workspace_id": "T01ABCD2EFG", "channel_id": "C05HJKL6MNP"},
    settings={"instructions": "Answer in the language of the question."},
)

print(channel.id)
```

Take `workspace_id` from the `slack.workspace_id` field returned by `client.beta.organization.claude_tag.slack_workspaces.list()`. Take `channel_id` from the channel's details in Slack.

The response is a `slack_channel` object whose `id`, such as `slch_011CZkZmRt4vNq8sHbYw2KdX`, identifies the channel within the API.